**Which organizations get per-workspace Claude Tag controls**

Separate enable switches and **Claude Tag version** settings for each Slack workspace and channel come with the Enterprise plan. A Team organization gets them too if a single on-or-off choice can't describe its Slack configuration. The label of the switch on the **Slack** page tells you which layout you have: organizations with these controls see **Respond in all channels** rather than **Respond in channels**.